`setup.skip` gets a temporary value of `false` in four cases when a Claude Enterprise MCP tunnel stack on Argo CD uses your own certificate authority (CA):

- a new CA, at the sync in the procedure for replacing your own CA
- a new cluster
- loss of the Secret that the setup component created
- a new tunnel ID or domain, at the sync that corrects a wrong one

Run a single full sync with this chart value, then restore `true`:

```yaml
setup:
  skip: false
```